**Cyber Verification Program: who should apply and who need not**

The Cyber Verification Program offers accepted organizations reduced safeguards on Claude Opus and Sonnet models. On August 21, 2026, while an expansion of the program was still pending, Anthropic encouraged all security teams performing legitimate cybersecurity work to apply. Organizations that were already enrolled and accepted needed to take no action, because Anthropic said it would reach out to them with updates.